**The cost of running many Claude Code workers together**

Before dispatching several background sessions from agent view (a research preview) or running `/batch`, the skill that splits a change into 5 to 30 subagents, account for what simultaneous workers consume. In Claude Code, having multiple sessions or subagents active at the same time carries a specific cost: token usage is multiplied.